An energy market researcher is preparing a briefing that touches several subjects at once: where cargoes are moving, which ships called at which ports, how refineries are running, and what freight costs look like. He wonders whether one Claude connector can reach all of it.

The Kpler MCP connector, a read-only plugin in the Claude marketplace, covers that ground according to its listing. The areas named there are analyst-verified trade flows, AIS vessel tracking (ship position data), port calls, refinery operations, freight markets, compliance risk, and supply/demand balances. For his briefing, trade flows, port calls, refinery operations and freight markets map onto his four questions, while supply/demand balances and compliance risk are available through the same connector. The description of the trade flows as "analyst-verified" is the listing's own wording.